**Baseline rows in a pairwise Claude eval: null for `win`, or drop the field?**

Neither. The eval report breaks when the primary metric is missing on the reference variant, and in a pairwise eval the reference is your baseline, the version that other variants are compared against. Give each baseline row the neutral value of the comparative metric. For a win metric, where a judge decides whether a variant's output beats the baseline's, that value is an even split:

```text
win = 0.5
```

Rows for the other variants carry their real results from the judge. The baseline rows carry the neutral value so that the primary metric is present on every variant.